**I heard the backend for Claude's Messages API got rewritten in Rust, with Claude doing much of it under engineers' direction. Is that right?**

Yes. The service that handles every Claude Messages API request was migrated from Python to Rust. Arvin Aminpour and Bharat Mediratta are engineers behind that migration, and they directed Claude through what Anthropic describes as a large scale Rust rewrite. The two of them discuss how they did it in "Migrating the Messages API from Python to Rust," which appears on the Claude Resources page at claude.com/resources. The original language was Python and the target language was Rust.